# Worked Example: A Nightly Claude API Job That Tells Two 429s Apart

A nightly script sends product titles to `claude-opus-5-6` through the Messages API. Its owner wants one message when the monthly spend cap is reached and another for every other 429. HTTP status alone can't separate them, because the API returns the spend cap's error code, `enforced_spend_limit_reached`, with a 429.

The Anthropic SDKs offer four ways to catch a failure: by error code, by HTTP status, by connection failure, or as any other error response. This Python script uses all four and needs the latest SDK version.

```python
import anthropic

client = anthropic.Anthropic()

def describe(title):
    try:
        return client.messages.create(
            model="claude-opus-5-6",
            max_tokens=1024,
            messages=[{"role": "user", "content": title}],
        )
    except anthropic.EnforcedSpendLimitReachedError as e:
        print("Monthly cap reached:", e.api_message)
    except anthropic.RateLimitError as e:
        print("Rate limited:", e.request_id)
    except anthropic.APIConnectionError:
        print("No response")
    except anthropic.APIStatusError as e:
        print("Other error:", e.status_code)
```

Swap the first two branches and `RateLimitError` would take the spend cap error as well. Any branch for an error code belongs above the broader branches for the same reason.

Each error code has a class or constant named after it, so the first branch has a counterpart in other languages:

- TypeScript: `Anthropic.EnforcedSpendLimitReachedError`
- Ruby: `Anthropic::EnforcedSpendLimitReachedError`
- Java: `com.anthropic.models.EnforcedSpendLimitReachedException`
- PHP: `Anthropic\EnforcedSpendLimitReachedException`
- C#: `Anthropic.Models.AnthropicEnforcedSpendLimitReachedException`
- Go: `anthropic.ErrorCodeEnforcedSpendLimitReached`
- Rust: `ErrorCode::EnforcedSpendLimitReached`